A link-preview feature in a note-taking app suddenly returns 400 errors from the Messages API on every request that includes the web fetch tool. The same company's Claude Managed Agents sessions keep running, but the agent gets errors when it tries to open pages.

Both symptoms fit one organization setting. On October 20, 2026, organization admins gained the ability to turn off web fetch on the **Capabilities** page of the Claude Console. With it off, a Messages API request that includes the web fetch tool fails with a 400 error. In a Claude Managed Agents session, `web_fetch` calls return an error result to the agent instead.

The developer can remove the tool from the requests or ask an admin to turn web fetch on. An admin who only wants to limit certain sites can leave web fetch on and set allowed or blocked domains on the same page.